**Reading the release off an inherited Kubernetes tunnel**

Taking over an MCP tunnel that someone else set up for Claude Enterprise on Kubernetes raises an early question: which release is this? Releases of the tunnel stack are named by Helm chart version, so the chart version is the value to look for. Provided the install was made with `helm`, you get it by running:

```bash
helm list -n mcp-tunnel
```

Compare the result with the supported range, which is Helm chart 3.0.0 and later.